**Briefing: units and dates that data-consolidate will not guess**

*Subject:* three rules in the data-consolidate skill of the Claude for Manufacturing plugin, which merges a plant's exports into one dataset.

*Time units must be declared.* A routing gives setup time and run time per unit for each operation on a part, and operation actuals give the hours booked against a production work order. For both, the skill instructs Claude to read the unit from the header (`setup_hours` and `run_min_per_unit` are examples) or from a unit column. Inferring it from how large the number is is ruled out: a run time of 0.12 makes sense as hours and as minutes. A row lacking a declared unit is marked `undeclared` and flagged.

*Disagreeing units stay visible.* If the routing and the actuals for one part and operation use different time units, both rows are flagged and both units are named. Every value remains as its system wrote it. The factor between minutes and hours is exact, yet it is not applied to the dataset. The flag exists so that a person sees two units, and a column harmonized without notice would hide the disagreement.

*Two integrity flags cover any tab.* `units_conflict` is raised when one key shows two units; no total spans them and no conversion happens. `future_timestamp` is raised when a created, last-modified or transaction date lies after the run time, and the `as_of` of the system that supplied it is then untrusted. The test skips due, promised and delivery dates.